A cloud architect reviewing a colleague's plan to leave Google's cloud asks where the Amazon prices and regional details came from, and what happens if live price data cannot be reached.

The Migration to AWS plugin, in the Claude plugin marketplace on claude.com, connects to two MCP servers, the external services it draws data from, for what its listing calls "enhanced accuracy." The first, AWS Pricing, supplies real-time cost data and has an offline fallback, which addresses her second question. The second, AWS Knowledge, supplies service documentation, regional availability and architecture best practices for Amazon Web Services (AWS). Cost figures are the job of AWS Pricing, while questions such as whether a service is offered in a given region fall under AWS Knowledge. The listing also notes that AWS pricing is based on current published pricing and may vary over time.